# Storing properties the Agent Skills spec does not define

A skill sometimes needs to carry information, such as an author or a version, for which the Agent Skills spec has no dedicated frontmatter field. The format provides an arbitrary key-value mapping for this, in which every key is a string and every value is a string too. Accidental conflicts between keys are possible, so choosing reasonably unique key names is advised. Skills with no extra properties can skip the mapping. Clients and authors find it in `SKILL.md` under the optional `metadata` field.